"How much is left on my balance right now?" calls for real-time information, and so does a question about a customer's policy details. A Claude chatbot that relies on embedding-based RAG (Retrieval Augmented Generation, which fetches material stored as vector representations) is not equipped well enough for such queries. The feature that brings live data into Claude's answers is tool use, which can also retrieve order details, look up customer information or cancel an order for the customer.